**A while back I set an org-wide install preference directly on one plugin, and now it ignores changes to our marketplace default. Can I just set it to the same value as the default to get it back in sync?**

No. In the Claude Enterprise Plugins API, setting the `organization` target stops inheritance even when the value matches the default. To restore inheritance, delete the plugin's own organization-wide setting:

```
DELETE /v1/organizations/plugins/{plugin_id}/installation_settings/organization
```

The organization-owned plugin then inherits its marketplace's default again, `organization_installation_preference_inherited` becomes `true`, and later changes to that default apply to the plugin. Any settings you made for individual groups are unaffected. The call requires the `write:plugins` scope.